**Picking which cases survive a trim**

A budget covers only 25 of an eval's 90 cases per round, and the user agrees to a smaller set for tuning their Claude API app. The baseline run's repetitions decide which cases stay. Sort the 90 by how much their results varied from one rep to the next and retain the first 25. When the rounds end, run all 90 on the starting configuration and on the winner to confirm the outcome. The 25 retained cases are called the discriminating cases.